Aggregate metrics can hide problems in a private equity target's revenue, so raw customer-level data should always be requested when it is available. The view worth pushing hardest for groups customers into annual cohorts and tracks each one year by year after acquisition, once in absolute dollars and once indexed so that Year 0 equals 100%. That view is the cohort matrix, and Anthropic's `unit-economics` skill, in the private-equity plugin of anthropics/financial-services, ranks cohort analysis above every other view for judging revenue quality.